Oleg assumed that a tool on his team's server would return a sentence. When he logged the output in his Ruby chatbot, he saw an array of hashes, and he isn't sure which part Claude should receive.

In the Model Context Protocol (MCP), a tool result's `content` is a list of block types. The Ruby MCP client tutorial therefore forwards only the text ones to Claude:

```ruby
tool_result_content = result.dig("result", "content")
result_text = if tool_result_content.is_a?(Array)
  tool_result_content.filter_map { |content_item| content_item["text"] }.join("\n")
else
  tool_result_content.to_s
end
```

`result` is the value returned by `call_tool` in the Ruby `mcp` gem. `filter_map` keeps each item's `"text"` and skips items without it, and `join("\n")` makes one string. When the content is not an array, the code falls back to `to_s`. Non-text blocks don't reach Claude in this client.